**What's the exact OpenSSL invocation for the CA that `cma-egress` needs? Curve, lifetime, extensions, all of it.**

For the self-hosted Claude Managed Agents egress gateway on Kubernetes, create the certificate authority (CA) with OpenSSL 3.0 or later. It uses a P-384 key and is valid for 825 days:

```bash
(umask 077 && openssl req -x509 -newkey ec -pkeyopt ec_paramgen_curve:P-384 -pkeyopt ec_param_enc:named_curve -nodes -days 825 \
  -subj "/CN=cma-server egress gateway" \
  -addext "basicConstraints=critical,CA:TRUE,pathlen:0" \
  -addext "keyUsage=critical,keyCertSign,cRLSign" \
  -addext "subjectKeyIdentifier=hash" \
  -keyout egress-ca.key -out egress-ca.crt)
```

Once you've loaded the certificate and key into the cluster, delete `egress-ca.key`. It's the CA's private key, and whoever holds it can impersonate any website to your sandboxes.